**Keeping a daily post short**

Hannah is head of support at a software company, and she has watched daily status updates swell before. They begin as a few lines, gain a paragraph here and there, and end up too long for anyone to read over coffee. She is about to ask Claude in Slack for a morning numbers post and wants to avoid the same drift.

When scheduling a recurring metrics report with Claude Tag, Hannah should name the format in her message:

```text
@Claude every morning at 8, post yesterday's key metrics as a chart with a two-line summary of anything unusual.
```

Here the format is a chart plus two lines. Stating it keeps the recurring post scannable instead of letting it grow each day. Warehouse metrics also need the channel's data warehouse connection, such as BigQuery or Snowflake.